An on-call engineer corrects one line in the configuration of a running Claude apps gateway on AWS and plans to push the rebuilt container under the name that it already has.

That plan does not fit the deployment from `examples/gateway/aws/terraform` in anthropics/claude-code. The config file, `gateway.yaml`, is baked into the image, and the ECR repository enforces immutable tags, so a deployed tag can never be silently re-pointed at different bytes. Any edit to `gateway.yaml` therefore means rebuilding the image under a new tag, pushing it, and bumping `image_tag` in `terraform.tfvars`.

The example's `setup.sh` script automates the naming by tagging images in this form:

```
<version>-cfg<sha8-of-gateway.yaml>
```

The tag carries a short hash of the config file alongside the version.